Four to five printed pages is the target size for the one-company earnings preview produced by a skill in Anthropic's `anthropics/financial-services` repository. Within that space the report is meant to be dense with figures and data, and its text takes the form of tight bullet points, not narratives that run over several paragraphs. The page target and bullet style are set by the Length Rule of `earnings-preview-single`, part of the S&P Global plugin.